Who should run the setup, and in which account? A restaurant-inventory software company asks this after deciding to pass Anthropic's safeguards program on to the restaurant chains that use its Claude-powered ordering assistant. The engineer who volunteered is not an admin, and she usually works in the organization where staff try out prototypes.

Offering Enterprise Frontier Safeguards (EFS) to customers on Claude Platform requires an Organization Admin, and that admin does every step in the organization that carries the customers' traffic. The prototype organization is the wrong place, and the work has to go to someone with the admin role in the right one.

Approval comes before any of it: Anthropic must have approved the company to offer EFS. Approval also has a limit that the company should check against its product, because not every approved company can offer EFS for a promptable offering.